`MCP_SDK_GENERATION=v1` took on a different meaning in Claude Code 2.1.323 (November 12, 2026). The v1 MCP (Model Context Protocol) client was removed, so the value was changed to run the v2 MCP client in a compatibility mode. That mode uses the earlier handshake and relaxes the OAuth sign-in checks.

```bash
MCP_SDK_GENERATION=v1 claude
```

On 2.1.323, this command starts Claude Code with the v2 client in compatibility mode, not with the old v1 client.